**Will naming one action turn off the rest of a tee sheet agent?**

The remote desktop that hosts a golf club's tee sheet can't keep a key pressed down. The developer wants to take that one action away from Claude but worries that mentioning it will disable everything left unmentioned.

It won't. In the `computer_toolset_20260801` computer use toolset, each of the 17 member tools, `zoom` among them, begins with `enabled` at `true` and `defer_loading`, the tool search setting, at `false`. The `configs` object is keyed by member name and changes only the members that it lists. All others keep those defaults.

```json
{
  "type": "computer_toolset_20260801",
  "configs": {
    "hold_key": { "enabled": false }
  }
}
```

Sixteen members remain available here. Should Claude call a withheld member anyway, the application answers that block with a `tool_result` marked `is_error: true`.